# How to ask Claude about a local PNG with the Anthropic C# SDK

This procedure sends `chart.png` from disk to `claude-opus-5-6` and prints the reply.

1. Import `Anthropic` for the client and `Anthropic.Models.Messages` for the request and response types. Add `System.IO` for file access and `System.Linq` for filtering the reply.
2. Create the client with `AnthropicClient client = new();`.
3. Turn the file into a base64 string by passing `File.ReadAllBytes` output to `Convert.ToBase64String`.
4. Wrap that string in a `Base64ImageSource`, set `MediaType = MediaType.ImagePng`, and assign it to the `Source` of an `ImageBlockParam`.
5. Call `client.Messages.Create` with a `MessageCreateParams` that sets `Model`, `MaxTokens` and `Messages`.
6. Select the text blocks from `response.Content` and print each block's `Text`.

```csharp
using System;
using System.Collections.Generic;
using System.IO;
using System.Linq;
using Anthropic;
using Anthropic.Models.Messages;

AnthropicClient client = new();

string imageData = Convert.ToBase64String(File.ReadAllBytes("chart.png"));

var response = await client.Messages.Create(new MessageCreateParams
{
    Model = "claude-opus-5-6",
    MaxTokens = 1024,
    Messages =
    [
        new UserMessageParam
        {
            Content = new List<ContentBlockParam>
            {
                new ImageBlockParam { Source = new Base64ImageSource { Data = imageData, MediaType = MediaType.ImagePng } },
                new TextBlockParam { Text = "What does this chart show?" },
            },
        },
    ],
});

foreach (var text in response.Content.Select(b => b.Value).OfType<TextBlock>())
{
    Console.WriteLine(text.Text);
}
```

In the last loop, `.Value` unwraps each response block and `OfType<TextBlock>()` keeps only the text ones. A program that avoids LINQ can iterate over `response.Content` directly and call `block.TryPickText(out var text)` on each block, reading `text.Text` when the call returns true.